The strings `"opt_in"`, `"opt_out"` and `"unspecified"` make up the full set of values with which the Claude Compliance API activity feed describes a workspace's clearance choice. They show up when a clearance grant request is created or updated (`platform_clearance_workspace_grant_request_set`) and when a clearance program assignment is created or updated (`platform_clearance_workspace_program_request_set`). On both activity types, which `GET /v1/compliance/activities` returns, the field that holds the value is named `opt_decision`.